Guessing has gone on for an hour at a home-brewing community site: the apply that updates its Claude Platform agent fails, and nobody can see the API traffic behind the failure. The Anthropic Terraform provider (`anthropics/anthropic`) logs every request and response when the environment variable `TF_LOG_PROVIDER` is set to `DEBUG`:

```bash
TF_LOG_PROVIDER=DEBUG terraform apply 2> provider.log
```

The `2>` redirect saves the log in `provider.log`.

Within the logged API requests and responses, the provider redacts two things: its own credentials, and every field that the schema marks as sensitive. The redaction stops there. A secret can still turn up in another field or in an error message, so someone has to check `provider.log` before it goes to a teammate or a forum thread.